The `export` command of an `ant` CLI admin sign-in also serves as the first renewal step for an `org:admin` token, which manages a Claude Console organization. The token is short-lived, and nothing renews the copy in `ANTHROPIC_AUTH_TOKEN`. Once requests return 401, run the command again, and it gets a new token if the old one has expired:

```bash
export ANTHROPIC_AUTH_TOKEN=$(ant auth print-credentials \
  --profile admin --access-token)
```

Should 401 responses continue, sign in with the same `ant auth login` command you used before, then export once more.